**Is my model covered?**

*Chatty question:* We run a mix of Opus, Sonnet and Haiku, and we're eyeing Fable too. Before I write code that catches `stop_reason: "refusal"` and resends to a different Claude model, which model IDs does that pattern cover?

*Answer:* Twelve models are listed as supported for retrying a refused request on another model:

- **Fable:** `claude-fable-5-2`, `claude-fable-5-1`, `claude-fable-5`
- **Mythos:** `claude-mythos-5-2`, `claude-mythos-5-1`, `claude-mythos-5`
- **Opus:** `claude-opus-5-6`, `claude-opus-5-5`, `claude-opus-5`
- **Sonnet:** `claude-sonnet-5-6`, `claude-sonnet-5-5`
- **Haiku:** `claude-haiku-5-5`

Claude Haiku 5.5 has no server-side fallback, so a retry in your own code is the way to handle its refusals. Whichever model receives the retry validates the request as usual, so the settings must fit it.